**Upgrading our AWS agent from Claude Sonnet 5.5 to Claude Sonnet 5.6. It compacts and sends thinking blocks back. Any catch?**

It depends on which AWS route you use. For compaction and preserved thinking, the beta Messages API feature that lets thinking in kept turns stay valid after an API-written summary, Claude Platform on AWS supports Claude Sonnet 5.6 and Amazon Bedrock does not list it. The same gap applies to Claude Fable 5.2 and Claude Opus 5.6: both are supported on Claude Platform on AWS and absent from the Bedrock list. The two routes overlap on Claude Fable 5.1, Claude Opus 5.5, Claude Sonnet 5.5 and Claude Haiku 5.5. Either route requires the `compact-2026-09-04` beta header.